The sandbox runtime (`@anthropic-ai/sandbox-runtime`, a beta research preview) enforces its built-in write denies, such as `.git/hooks`, differently by platform when wrapping Claude Code. On macOS each deny is checked at write time, which extends it to nested files and to repositories created during the session. On Linux and WSL2 the deny list is built once, at launch. It reliably covers the project root and includes a best-effort shallow scan for nested copies existing at that moment, described under `mandatoryDenySearchDepth` in the package README. Anything created later, by `git init`, `git clone`, or scaffolding, is not covered.